**`read_console` and `read_network` in the browser use tool**

`read_console` and `read_network` are diagnostic members of `browser_toolset_20260801`, the Claude API's browser use toolset, and both are disabled by default. Each returns what a tab accumulated since the last read, one line per entry. `read_console` reports log, warning and error lines. `read_network` reports network requests with method, URL, status, MIME type and timing. This `tools` entry turns both on:

```json
{
  "type": "browser_toolset_20260801",
  "configs": {
    "read_console": { "enabled": true },
    "read_network": { "enabled": true }
  }
}
```